Roofing crews send site pictures to an estimating assistant on Claude Opus 5.5. To keep requests light, the app keeps only the ten newest pictures and shrinks older ones. Claude's earlier reasoning then fails preserved thinking, the Claude API check that the conversation before a replayed thinking block is unchanged.

The break is `media_stripped` (kind `blocks_removed` or `blocks_modified`): images or documents in earlier turns were dropped, downsized or replaced with a placeholder. The request-comparison script `prefix_diff.py` prints `content[j] (image) removed`, and the code to inspect is image caps and resizing of stored turns.

Shrink each picture at ingestion, before its first send. If a cap on user-turn images truly cannot be avoided, strip deterministically down to the cap minus some headroom, and accept that every crossing of the cap is still an edit.